Diego's company runs everything on AWS, so his concert-venue booking agent reaches Claude Haiku 4.5 through Amazon Bedrock (`bedrock-runtime`). The agent checks stage availability, then crew rosters, and he wants Claude to reason after each lookup. He knows the name of the beta that enables this but can't tell where in the request it belongs.

With extended thinking (the deprecated thinking type `"enabled"` with `budget_tokens`), Claude thinks between tool calls only with the `interleaved-thinking-2025-05-14` beta. On `bedrock-runtime`, it goes inside the request body, as an entry of the `anthropic_beta` array:

```json
{
  "anthropic_beta": ["interleaved-thinking-2025-05-14"]
}
```

The rest of the request body sits alongside that field. Claude Haiku 4.5 interleaves with this beta. Claude Opus 4.6 does not, since only adaptive thinking interleaves there.